Fine-grained control over an agent comes from writing its loop yourself with direct access to the model, and the Claude Platform product for that approach is the Messages API. The opposite situation is also common: the task runs for a long time or proceeds asynchronously, and configuring a ready-made harness is more appealing than building one. Anthropic covers that case with a harness on managed infrastructure, offered in beta under the name Claude Managed Agents.